**My team lives in Word and keeps files in Google Drive. Would GC AI force us into a separate website all day?**

It wouldn't. GC AI, the Claude-powered platform for in-house legal teams, has a web interface, but it also offers a Microsoft Word plug-in and Google Drive connectivity. Anthropic's case study describes a consistent intelligence layer that carries a lawyer's company-specific context, playbooks, and prior work product across every surface. Before finalizing advice or documents, lawyers review the output, check the reasoning, and confirm the relevant legal sources. CEO Cecilia Ziniti said GC AI embeds AI "directly into the way in-house lawyers complete their work."